On her first week as a junior analyst at a wealth management firm, Priya is told that an advisor will pass her a write-up on a potential client. She wants to know how it is organized so that she can find what she needs quickly.

The write-up follows the analyst handoff template from the prospect-intake skill in Claude for Financial Advisors, Anthropic's plugin of advisor workflows for Claude Cowork. The template has three numbered sections:

```markdown
## 1. Per-Account Line Items
## 2. Data Quality Flags
## 3. Inferred vs. Read
```

Per-Account Line Items holds the details and holdings of each account. Data Quality Flags lists problems such as a partial scan or missing cost basis. Inferred vs. Read states where each figure came from. Priya can take the numbers from the first section, then check the second and third before using them in the full proposal.